**One run refreshes the agent and whatever depends on it**

Change the prompt in `reviewer.md`, apply once, and the Claude API deployment that points at that file is updated too. Editing a skill has the same effect on the agents that list it. This works because `ant apply` (`ant` CLI 1.30.0 or later) pins agent and skill references to the version it has just applied. An unmanaged agent has no file to point at, so it is written as an `agent_...` ID. Managed files use relative paths, valid even within an object like a deployment's `resources` entry, whose other keys (`access`, for example) are kept.